**I've made a mess testing my Claude Code plugin marketplace. Quickest way to reset? Do I uninstall each plugin first?**

You don't need to uninstall them one by one. A single command in your shell removes the marketplace from Claude Code and uninstalls its plugins too:

```bash
claude plugin marketplace remove my-marketplace
```

Replace `my-marketplace` with your own marketplace's name. After that you can start over: fix `.claude-plugin/marketplace.json`, run `claude plugin validate ./my-marketplace`, add the marketplace again and install a plugin from it. Keep the side effect in mind if you only meant to drop the marketplace registration, because the plugins you installed from that marketplace are uninstalled along with it.